No Claude model has to be ruled out of a project because it cannot reason ahead of its reply. Picking a model for a debugging assistant or an analysis tool leaves two narrower questions: does this model reason by default, and which `thinking` values will it take in the Messages API? Both answers depend on the model. The capability itself, called thinking, is offered on all Claude models on Claude Platform.